An empty reasoning part in the assistant-ui × Claude Managed Agents quickstart is intentional, not a rendering fault. The reducer leaves it blank because the underlying session event only marks that the agent has started working and holds none of the reasoning itself. A component built to read `thinking.text` would have nothing to show, as no such field exists. The Claude Managed Agents event behind this behavior is `agent.thinking`.